**Planning a batch job on self-hosted Claude Managed Agents where a single dynamic workflow run starts about 5,000 agents over its lifetime. Feasible?**

Yes with the Postgres store, no with the memory store. The total number of agents that one workflow run can start is capped by `workflows.max_agents_per_run` (environment variable `CMA_WORKFLOWS__MAX_AGENTS_PER_RUN`). Its default is `1000`, so your job needs a higher value: a run that requests more agents than the cap ends in an error.

How high you can go depends on the server's `store.backend` setting. With `postgres` the maximum is `10000`, which leaves room for 5,000. With `memory` the maximum is `2000`, which doesn't. The lowest accepted value is `1`.